A sales manager had Claude fill in the company's slide template and fears that dummy filler text is still hiding somewhere. Content QA, the text check required by the pptx skill in Anthropic's anthropics/skills GitHub repository, addresses this. It starts by printing the deck's text so Claude can check for missing content, typos and wrong order:

```bash
python scripts/slide_text.py output.pptx
```

Because the manager's deck uses a template, the skill adds a search for leftover placeholder text, piping the same output to `grep`:

```bash
python scripts/slide_text.py output.pptx | grep -iE "\bx{3,}\b|lorem|ipsum|\bTODO|\[insert|this.*(page|slide).*layout"
```

The pattern looks for strings of three or more x's, lorem ipsum, TODO notes, text beginning `[insert`, and phrases about this page's or slide's layout. If `grep` returns any results, Claude must fix them before declaring success.